**`tool_choice` omitted. What's the default?**

That depends on whether the Claude Messages API request includes tools. `tool_choice` is the parameter that controls whether Claude calls a tool, and it has two different defaults:

| Request | Default | Effect |
| --- | --- | --- |
| Provides tools | `auto` | Claude decides between calling a tool and answering without one |
| Provides no tools | `none` | Claude can't call tools |

Suppose you pass `get_order_info`, `send_email` and `create_invoice` in `tools` and leave the parameter out. The request acts as though you had sent `{"type": "auto"}`, so the response may contain a call to one of those three, or it may be a plain reply with no `tool_use` block at all. Your handler has to be ready for both outcomes.